35,000+ hours of script reading saved and users at 200+ companies: these were the figures Anthropic's case study reported, as of its publication, for a tool that produces written analyses of screenplays known as script coverage. The same study credits the improved quality of that coverage after Claude was integrated with letting the company close several key enterprise deals. The tool is ScriptSense, made by Jumpcut.